**Briefing: the size and shape of the Zoom Team Chat API inventory**

*Subject.* The Zoom plugin in anthropics/knowledge-work-plugins is a partner-built Claude plugin that helps plan, build and debug Zoom integrations. Its rest-api skill keeps the authoritative Team Chat endpoint inventory in `references/team-chat.md`, a mirror of the official Zoom API Hub OpenAPI document for that product area.

*Origin of the data.* Methods and paths are generated from the official API Hub `paths` object. The canonical OpenAPI JSON is https://developers.zoom.us/api-hub/team-chat/methods/endpoints.json, and the base URL is `https://api.zoom.us/v2`.

*Totals.* The inventory lists 107 endpoint operations on 69 path templates, sorted under 16 tags. An operation is one HTTP method on one path, so a single path template can carry several operations. A tag is a named group of operations.

| Tag | Operations |
|---|---|
| Chat Channels | 16 |
| Chat Channels (Account-level) | 16 |
| Chat Messages | 15 |
| Shared Spaces | 13 |
| IM Groups | 8 |
| Chat Channel Mention Group | 7 |
| Chat Migration | 7 |
| Legal Hold | 6 |
| Chat Files | 4 |
| Chat Emoji | 3 |
| Chat Reminder | 3 |
| Contacts | 3 |
| Chat Sessions | 2 |
| Reports | 2 |
| IM Chat | 1 |
| Invitations | 1 |

*Reading the table.* The two channel tags tie for first place with 16 operations each, followed by Chat Messages and Shared Spaces. IM Chat and Invitations hold one operation apiece.